**Context injected at send time and then forgotten**

Some applications attach details like the working directory just before calling the Claude API, then save the message as the user wrote it. On the following request the attached details are missing, so Claude's thinking from that turn is now preceded by different content. With preserved thinking, the feature by which models such as Claude Opus 5.6 keep earlier thinking, the mismatch can invalidate it. The fix is to store code-added context together with the message it was added to.